**Say a developer logs out mid-afternoon while their telemetry is going directly to our collector. Does Claude Code flush whatever is left first?**

No, the leftover data is lost. This applies when a Claude apps gateway managed policy sets `OTEL_EXPORTER_OTLP_ENDPOINT` so that sessions export straight to your collector instead of through the gateway's relay. Once the developer signs out, exports to that collector stop, and Claude Code drops each remaining batch rather than sending it.

Signing in to a different gateway has the same effect: exports to your collector end, and the remaining batches are dropped. Direct export is available on Claude Code v2.1.265 or later on the developer's machine, while earlier clients export through the relay.